Anthropic's Files API, served at `/v1/files`, gained page-based pagination for files when it moved out of beta. The changelog entry that declared the Files API a stable API listed pagination as one of two additions for files. The other was an optional expiration, after which a file's content can't be retrieved through the API.